**Am I right that the TRES validation skill tries the contract address before the ticker symbol when it pairs a balance with a DeBank token?**

You are. The `tres-asset-balance-validation` skill in the TRES Finance plugin for Claude Code matches regular assets in three tiers, most specific first:

1. Contract plus chain
2. Symbol plus chain
3. Symbol only

The first tier is the best and most precise. It compares the TRES field `asset.contract.identifier` with the DeBank token's `id`, both converted to lowercase, and it requires that they be on the same chain. The second tier serves native tokens that have no contract, and the third is the last resort.